**Asked for today's artifact activity and got an error. Also, yesterday's count changed since I last pulled it. Bug?**

Both are expected. The Claude API's beta Get Artifact Activity endpoint (`GET /v1/organizations/analytics/artifacts`) is not real time: data typically becomes available with a 1-day lag, and the exact lag varies by query. When the `date` you send is too recent, the error names the latest day that is available, so read it and retry with that day or an earlier one.

The shifting count has a different cause. Figures for a day may be revised by a few percent over the days that follow. If you store these numbers, treat recent days as provisional and fetch them again later.